The inference provider for a self-hosted Claude Managed Agents server can be any of four services if you want risk detection, the feature that flags risky sessions: the Claude API, Amazon Bedrock, Claude Models on Google Cloud (Google managed), or Microsoft Foundry. Two need extra setup. On Microsoft Foundry, map the model ID if your deployment's name differs from it. On Google Cloud, the organization policy `constraints/vertexai.allowedPartnerModelFeatures` must allow this value:

```
publishers/anthropic/models/claude-haiku-5-5:structured_outputs
```